Properties with no matching field on the Go struct remain readable after the Anthropic Go SDK parses a Claude API response. You look them up by name in a map whose values are `respjson.Field`, then call `.Raw()` to get the raw JSON string. On a response struct like the `message` produced by `client.Messages.New()`, that map is `message.JSON.ExtraFields`.

```go
field := message.JSON.ExtraFields["my_field"]
fmt.Println(field.Raw())
```